Where do the permitted hosts go when self-hosted Claude Managed Agents runs its egress gateway, the `cma-egress` sandbox proxy, under Docker Compose? Adding an `egress` section to `compose.config.yaml` is the wrong place, since `docker-compose.egress.yml` already sets the rest of the server's `egress` settings. Put the hosts in `.env` as one comma-separated value. To allow `api.github.com`, the line uses the variable `CMA_EGRESS__ALLOWED_HOSTNAMES`:

```
CMA_EGRESS__ALLOWED_HOSTNAMES=api.github.com
```